**Four numbers describe a browser zoom area in the Claude beta Messages API**

Four numbers, no more and no fewer, tell the browser toolset's `zoom` tool which part of the viewport to crop in the Claude beta Messages API. They are written as [x0, y0, x1, y1] and measured in viewport pixels, in the same space that a full screenshot uses. The array is passed as `region` in `BetaBrowserZoomInput`, where both `minItems` and `maxItems` are 4.

```
region: array of number
  [x0, y0, x1, y1] in viewport pixels.
  minItems: 4, maxItems: 4
```